Keeping Anthropic's default ES256 signatures is possible for a Sign in with Claude (beta) app built on version 5 of `openid-client`, even when the library has been rejecting tokens because it expects RS256. Since the library can be told to expect ES256, the app does not have to be switched to RS256. Give the client's metadata the value `ES256` for the field `id_token_signed_response_alg`.